**My validation code keeps one effort allowlist of models per cloud and uses it for both Messages API calls and agents. Any cloud where that breaks?**

It breaks on Amazon Bedrock, the only cloud platform where the two effort lists differ: 11 models for the Messages API and 17 for Managed Agents. Neither list contains the other. Managed Agents adds Claude Fable 5.2, Claude Mythos 5.2, Claude Opus 5.6, Claude Opus 4.6, Claude Opus 4.5, Claude Sonnet 5.6 and Claude Sonnet 4.6, while Claude Mythos 5 is on the Messages API list only.

A shared allowlist is fine on Claude Platform on AWS (15 models) and Claude Models on Google Cloud (Anthropic managed) (18 models), where both APIs list identical models for effort, the parameter that controls Claude's token spending.